Vertiso Memory, a memory layer for AI agents listed in the Claude marketplace, offers session tools in addition to its tools for capturing and searching memories. Its listing gives hello, handoff and wrap-up as examples. The purpose of these session tools, the listing says, is to let work continue cleanly across sessions and across devices.